Three status tags classify the changes in a Claude API preserved-thinking migration, where every cause of invalidated thinking gets its own diff. *Applied and measured* comes with break share and first-break turn before and after the fix, plus an eval score where an eval exists. *Proposed* comes with the expected effect. *Needs an eval* marks behavior-affecting fixes that lack one, safety fixes aside. The scheme holds for any model with preserved thinking, such as Sonnet 5.5+ or Claude Fable 5.1.